**How to prepare the Agent Proxy egress check for a runner directly on a Linux VM**

These steps apply to a self-hosted Claude Code runner that runs directly on a VM and uses the self-hosted Agent Proxy (public beta). The script `egress-check.sh` tests the egress rule, which limits what the runner can reach.

1. Boot a throwaway VM from the runner image, with the same egress rule and hosts entry as your runners. Keep the outbound rules of any firewall outside the VM off this machine, so that only the egress rule blocks traffic.

2. Confirm that `curl`, `getent`, `openssl`, `ping` and `timeout` are installed, because the script exits with status 2 when one is absent. An image without `ping`, such as the example runner image, needs the `iputils-ping` package.

3. Fill in the values at the top of the script. The template looks like this:

```bash
PROXY_HOST='<proxy-host>'
PROXY_PORT=8443
API_IP='<api-ip>'
DNS_IP='<resolver-ip>'
UPSTREAM='<internal-upstream-ip> 443'
NODE='<node-or-host-ips> <port>'
KUBE_API='<kubernetes-api-ip> 443'
LOCAL_SSH='127.0.0.1 22'
DIRECT_API_OPEN=no
```

A value in the wrong format makes the script print `Set <name>`, for example `Set DNS_IP`, and exit with status 2.

4. Set `NODE=none`, since the runner is directly on a VM, and `KUBE_API=none`, since it is outside Kubernetes. Change `LOCAL_SSH` to `none` if the VM has no SSH server.

5. Expect kernel checks in place of node address checks. With `NODE=none`, the script requires the following:
   - The `smc` and `rxrpc` modules are off, meaning that `modprobe -n -v` ends with a line starting `install /bin/false`.
   - Multipath TCP is off, meaning that `/proc/sys/net/mptcp/enabled` is absent or contains `0`.
   - `/etc/request-key.d/dns_resolver.conf` contains the line `create dns_resolver * * /bin/false`.